A startup's chief financial officer thinks in dollars, not token counts. When he sees that a balance is off by five percent, his first question is how much money that is.

In the report built by the tres-asset-balance-validation skill, from the TRES Finance plugin for Claude Code, the dollar figure sits right beside the number. The skill compares TRES Finance balances with DeBank, and it shows a fiat value in parentheses next to every token amount, as in `846,492.356 ($17,562.21)`. It does the same next to every delta % (the percentage gap between the two amounts), as in `5.33% ($81.21)`. The format is `($X,XXX.XX)`, always with 2 decimal places and comma-separated thousands. When a fiat value is null or missing, it is left out entirely, so the CFO never sees a pair of empty parentheses.